# Post-incident review: a dependency-upgrade run that never finished

**Scenario.** A team runs Claude Fable 5 as an autonomous agent that upgrades packages across many services. Nobody monitors it. In the morning the job is incomplete, and the logs show three halts, all late in long sessions.

**Halt 1.** The last message read "I'll now run the integration suite," with no tool call after it. Claude Fable 5 occasionally ends a turn this way deep into a long session.

**Halt 2.** The agent asked permission to continue although it had everything it needed. This is the other rare form of early stopping. With a person present, "continue" or "go ahead and do it end to end" would have been enough for either halt.

**Halt 3.** The agent offered to summarize and hand off. The harness had been showing it a countdown of remaining tokens, the most common trigger for this occasional behavior.

**Actions.**

1. Add a system reminder for autonomous operation. It states that the user is not watching in real time and cannot answer mid-task, and that reversible actions following from the original request go ahead without asking. It also has the model inspect its last paragraph: a plan, question, list of next steps or promise about undone work means doing that work now with tool calls. The turn ends only on completion or when blocked on input only the user can provide.
2. Add a checkpoint instruction that lists valid pauses: a destructive or irreversible action, a real scope change, or input only the user can give.
3. Stop showing the countdown. If it must stay, append: "You have ample context remaining. Do not stop, summarize, or suggest a new session on account of context limits. Continue the work."